An endpoint engineer writing a cleanup script for retired conversations has spent an hour hunting for the search database. Claude can find old chats, so he assumes that a catalogue of their text exists somewhere and must be purged too.

There is nothing to find. Claude Desktop on third-party (3P) keeps no index of conversation content, server-side or local. Each search, whether Claude or the user runs it, scans the per-session files on the device on demand. Claude's own search of past chats is available in version 19.56994.0 or later, and it works the same way.

Each conversation's files stay in a directory of their own. His script needs no index step: deleting a conversation's session state file under `local-agent-mode-sessions/` and its working directory removes the transcript, audit log, uploads and outputs.